The morning after a pilot group at a travel company got the merged Chat and Cowork setup, developer Sana looks for adoption numbers and finds little. She also maintains scripts that pull data from the Claude Enterprise organization and is about to request fresh API keys for them.

She can wait on the first and skip the second. The unified Claude experience has its own analytics dashboard under Analytics > Chat and Cowork unified, and new activity can take up to two days to show up there. Existing keys work with the Compliance, Analytics, Cost and Usage, and Admin APIs, so her scripts need no new credentials. Any script that totals Chat and Cowork spend, tokens, or messages should include the Chat and Cowork unified line, where this usage is reported.